A platform engineer plans a careful pilot. Her self-hosted environment has ten runners, and only two will send their Claude Code traffic through the new credential-adding proxy. She intends to upgrade those two and leave the other eight on their older Claude Code version.

That plan can break sessions on the eight. With the self-hosted Agent Proxy (public beta), the effect begins once the environment has an Agent Proxy key. From then on, the environment's sessions on an outdated Claude Code can fail, even on runners that don't use the proxy.

The order of work matters. She first updates all ten runners in the environment, including those outside the pilot, and issues the Agent Proxy key only afterward.